**`PROXY_IMAGE` and `TUNNEL_CLIENT_IMAGE` with custom-built images**

`PROXY_IMAGE` and `TUNNEL_CLIENT_IMAGE` in `.env` select the images that a Claude Enterprise MCP tunnel's Docker Compose stack runs. If you built images for a forward proxy, point these variables at the ones you built: `PROXY_IMAGE` for `tunnel-gateway` and `TUNNEL_CLIENT_IMAGE` for `tunnel-client`. Each value takes the form `<repository>@<digest>`. Sign in to your registry on each host.

```bash
PROXY_IMAGE=<repository>@<digest>
TUNNEL_CLIENT_IMAGE=<repository>@<digest>
```